The harness of Anthropic's archived riv2025-long-horizon-coding-agent-demo, meaning the codebase that runs the agent, exposes no HTTP endpoints. Its interface has four parts. The first is AWS Bedrock AgentCore invocation, where `invoke_agent.py` calls `bedrock_agentcore.runtime.invoke_agent()` with a JSON payload. The second is GitHub polling, where `issue-poller.yml` queries the GitHub API for approved issues every 5 minutes. The third is a set of SSM parameters for state. The fourth is Git, since the agent's output takes the form of commits to the `agent-runtime` branch.